**`bundle_on_call` in the Claude Tag organization API (beta)**

`bundle_on_call` is an error code of Anthropic's beta Claude Tag organization API, returned with HTTP status 400. It means that the Bundle is managed in claude.ai and can't be changed through the API. A Bundle is the Claude Tag resource that holds Bundle Domains and grants access to repositories. The `details` value is a `BetaBundleOnCallErrorDetails` object, which has `error_code` as its field.

```
details: BetaBundleOnCallErrorDetails
  error_code: "bundle_on_call"
```